**Tabletop exercise: a tampered dependency in the sandbox image**

This drill is for teams that self-host sandboxes with Claude Managed Agents (beta) and whose worker, the process that serves sessions, authenticates with the environment service key, `ANTHROPIC_ENVIRONMENT_KEY`. That key authorizes polling the environment's work queue and submitting results to sessions.

**Scenario.** A library in your sandbox image turns out to have shipped a malicious release. You cannot rule out that it read the service key.

**Prompt 1: Who would have caught the bad library?** Only your side could have. Anthropic cannot verify a worker build, since it inspects neither the sandbox image nor the runtime. A compromise of the image's supply chain is undetectable from where Anthropic sits.

**Prompt 2: Anthropic has reported nothing. Is the key safe?** Silence settles nothing. Spotting anomalous usage patterns is within Anthropic's ability, but knowing that your key was compromised is not.

**Prompt 3: What happens to the key?** Suspicion is enough to act on. Revoke the key and generate a replacement immediately. Every request is checked for revocation, so the old key fails on the worker's next call. Put the new key in a secrets manager, not in the image or an environment file.

**Debrief.** The drill touched two of the five things that Anthropic cannot do for a self-hosted sandbox: know that your key leaked and verify your worker build. Plan later drills around the other three, which are isolating tools inside your sandbox, enforcing a permission policy against code on the worker's host, and enforcing data retention in your environment.